An arm64 Linux machine needs different virtualization packages from an x64 one when Claude Desktop was installed straight from the .deb file. The x64 list, `qemu-system-x86 ovmf virtiofsd`, is not the one to use there. Only `virtiofsd` appears in both lists. For Claude Cowork to run commands locally on arm64 in the Linux beta, the packages to install are these:

```
qemu-system-arm qemu-efi-aarch64 virtiofsd
```